**Why `/claude` and `@claude-bot` get no reply on GitHub**

A pull request or issue comment that says `/claude` or `@claude-bot` goes unanswered by a repository that uses the default trigger, because the comment must include `@claude` as a complete word. This is worth confirming whenever Claude seems to ignore a request. Teams that want Claude to answer to some other phrase can change it in the workflow: the Claude Code GitHub Action reads it from the `trigger_phrase` input, which falls back to `@claude` when left unset.